**I'm filling in the allowed redirect list on our OAuth server for a Claude connector. What goes there? Is one URL enough?**

You need two entries to cover all the Claude apps. For the hosted Claude surfaces, allow this redirect URI:

```
https://claude.ai/api/mcp/auth_callback
```

For Claude Code, allow a loopback redirect as well. The claude.ai callback is the one for the hosted surfaces, and Claude Code uses the loopback redirect, so a list holding only the first entry leaves Claude Code out. This applies to an MCP (Model Context Protocol) server that authenticates users with OAuth 2.0. Anthropic's "Callback URLs" guidance describes both redirects in detail.